Calling code in a chat application needn't know whether a turn opened a message thread, extended one, rebuilt it or went without. With this beta Messages API feature, which keeps a Claude conversation on the server briefly, Python code that sets `thread` itself can hide all four paths (create, continue, replay, fallback) in one function of its own. It accepts a list of `BetaMessageParam` holding only the latest turn and returns a `BetaMessage`, both from `anthropic.types.beta`. That function is `send`:

```python
send([{"role": "user", "content": "Hi! I have a question about an order."}])
reply = send([{"role": "user", "content": "How long does standard shipping take?"}])
```